Verifying real-world functionality of the Claude Agent SDK for Python is the job of a set of tests that talk to the actual Claude API. Such tests are called end-to-end tests, or e2e tests for short. In the GitHub repository anthropics/claude-agent-sdk-python, where the Python SDK is kept, they are collected in the directory named `e2e-tests/`.